**Cowork when plugins and skills are off for the organization**

Cowork follows the organization-wide switch for plugins and skills, found under Policy in Organization settings on Claude Team and Enterprise plans. Once that switch is off, Cowork tasks on members' computers start without plugins. This covers plugins that members added to Cowork themselves, not only the ones the organization provides. The tasks also start without the skills that sync from claude.ai.